**Forecasting question. A 10-turn agent task on the Claude API costs us X. Is a 40-turn task about 4X?**

Expect considerably more. Task cost grows with roughly the square of the turn count, because every turn resends the whole conversation: system prompt, tool definitions and all earlier turns. As a simplified illustration, suppose each turn adds one equal-sized chunk of text. Ten turns send 1 + 2 + … + 10 = 55 chunks in total. Forty turns send 820 chunks, about 15 times as many for four times the turns. Real turns vary in size, so measure your own workload. Prompt caching softens the bill by repricing already-cached content to the model's cache-read rate, a small fraction of base input that differs by model.